When auditing an agent that runs in a cloud sandbox with `limited` networking, look at how it works with memory. Sandbox code that changes memory stores through Claude API calls is affected by the restrictions in Claude Managed Agents (beta), and rejected calls need to move out of the sandbox. Use of a store that is mounted needs no such change. The memory store restrictions reach no further than Claude API calls, so mounted memory stores remain usable.